# Deciding between a Message Batch and standard requests

The Claude API can take requests in two ways. A standard request is a single call made with `client.messages.create()`. A Message Batch bundles many requests and submits them together through the Message Batches API. Three questions settle which one fits.

**Is a person waiting for the reply?** If so, use a standard request. A customer typing into a chat window needs an answer now, and a batch makes no such promise. Most batches are done within an hour, but one can take as long as 24 hours, so a batch is only appropriate when the app can tolerate that wait.

**Is there a large amount of work that nobody needs immediately?** This is the case that batches are made for. An app that sends Claude hundreds of requests, for instance to summarize a large set of documents, label data, or test a prompt against hundreds of examples, pays 50% less per request in a batch than it would with standard requests. The price of that discount is timing and order: replies may need up to 24 hours, and they come back in any order.

**Does your platform offer the API?**

| Platform | Message Batches API |
|---|---|
| Claude API | Available |
| Claude Platform on AWS | Available |
| Claude Models on Google Cloud (Anthropic managed) | Available |
| Amazon Bedrock | Not available |
| Microsoft Foundry | Not available |
| Claude Models on Google Cloud (Google managed) | Not available |

Amazon Bedrock and Google Cloud each provide their own way of sending requests as a batch. On Google Cloud, find out whether your Claude models are Anthropic managed or Google managed, because the answer differs between the two.